Slack's Chief Product Officer, Jaime DeLanghe, advised anyone building an effective human-agent team, meaning a team where people and AI agents share the work, to start soon but start small. The steps are to bring a group of people into a shared channel with Claude, give them the same set of resources, and let them work. Anthropic's article on Slack's human-agent teams adds that, if Slack's experience is any guide, what the group builds will spread on its own.